**Keeping an overnight job alive when one call fails**

A data engineer's nightly script merges duplicate names for people, places and organizations. One failed request crashes the run, and the morning graph is empty.

The Claude Cookbook knowledge graph guide handles this in Python by wrapping each per-type call in `try/except anthropic.APIError`. If the call fails, every name of that type becomes its own cluster, unmerged but kept. Below, `resolve` asks `claude-sonnet-5-5` to cluster the entities, and `Cluster` is a Pydantic model with `canonical` and `aliases`:

```python
try:
    clusters = resolve(etype, entities_of_type)
except anthropic.APIError as e:
    clusters = [
        Cluster(canonical=n, aliases=[n]) for n in {x["name"] for x in entities_of_type}
    ]
for cluster in clusters:
    canonical_info[cluster.canonical] = {"type": etype, "aliases": cluster.aliases}
    for alias in cluster.aliases:
        alias_to_canonical[alias] = cluster.canonical
```

Two dicts result. `alias_to_canonical` maps each alias to its canonical name, and `canonical_info` holds the type and aliases for each canonical name.